`TLS certificate reloaded` is the `mcp-proxy` log line to watch for when a Docker Compose MCP tunnel install in Claude Enterprise switches to a certificate authority (CA) that setup added. Rerun the command below from the deployment directory until the line appears with a time later than the setup run. If 2 minutes pass without it, create the proxy and tunnel client containers again instead. Research preview tunnels need release 3.0.0 or later.

```bash
docker compose logs --since 1h mcp-proxy
```